Some people want an AI assistant's help without leaving their Slack conversations, while others work in the Claude apps and need Slack messages as context for deeper research. On October 1, 2025, Anthropic announced an option for each case. The first places Claude inside a Slack workspace and is called Claude in Slack. The second lets Claude search and cite relevant Slack messages while chatting in the Claude apps, and it works through the Slack connector.